Zoom products identify an RTMS media stream's origin with different fields: meetings and webinars use `meeting_uuid`, while Video SDK sessions use `session_id`. A backend tracking active RTMS sessions needs to store whichever one applies. The RTMS lifecycle document in the partner-built Zoom plugin for Claude handles all three products with one expression, which takes `meeting_uuid` when present and falls back to `session_id`:

```javascript
idValue: payload.meeting_uuid || payload.session_id
```

The result is kept under the name `idValue` in the tracked session's record, which also contains a `startTime`.